**Where's the line on what I may charge to a linked customer?** *Say I run a smoke test using Acme's user profile after each deploy.*

That test is your own usage, so don't bill it to Acme. Linked billing (beta, part of Claude Platform OAuth) allows billing a customer only for usage they direct you to make: the Claude usage that the customer and their users cause in your product. Testing, evaluations, and work for other customers are excluded.

The Claude API can't check this, so the responsibility is yours. You accept the Linked Billing Beta Terms when you create your OAuth app. Unless Anthropic has limited your organization to billing customers, pay for the test yourself with this request body field (it needs the `user-profiles-billing-2026-10-01` beta header):

```json
"billing_policy": {"bill_to": "self"}
```